**Two repeat approvals, one error, one fix**

Different histories can lead a connected customer's code exchange to `invalid_grant`. One app asked the customer to re-approve `billing:attribution offline_access` in order to get new OAuth tokens. Another tried to change scopes, received a 5xx response, and sent the customer back to approve the new scopes. Both apps take the same path out under Linked billing, the Claude Platform beta that connects a customer's Claude organization to a user profile: unlink the customer, then have them link again.